A woman who owns a small fitness studio wonders whether her margins are healthy, and whether comparable studios nearby do better. She keeps her books in QuickBooks and uses Claude.

According to its listing, the "[Retiring] Intuit QuickBooks" connector for Claude turns a business's financial data into "clear, decision-ready insights" and now also takes action on that data. For her first question, it analyzes profitability, cash flow and balance sheet health. For her second, it benchmarks performance, meaning it compares her results against similar businesses in her industry and region.

One condition matters for her planning. This connector is retiring, with removal from the directory on Dec 22, 2026, and a shutdown in January 2027. The listing tells users to connect "Intuit QuickBooks" to keep using QuickBooks in Claude.